When every call to `GET /v1/compliance/organizations/{organization_id}/settings` in the Claude Compliance API fails with a 403 `permission_error`, check the `Got:` list in the message, which shows the scopes the key carries. If the sole entry is `read:compliance_org_settings`, the Compliance Access Key holds a scope that has been retired. That scope grants access to nothing, and key creation no longer offers it.